The head of customer support at a travel company is tired of emailing IT whenever his team's shared monthly Claude allowance needs a top-up. He asks for the right to adjust it himself, for his team only.

In Claude Enterprise, that allowance is a pooled group budget, and four kinds of people can set one: Owners, Primary Owners, the Billing role, and custom roles with Billing (Can manage). IT could grant him a custom role with Billing (Can manage), which takes effect only if his organization role is set to Custom.

The "my team only" part isn't possible. The Billing permission applies to the whole org, so anyone who can edit one group's pool can edit every group's pool. If he mainly needs visibility, a custom role with Billing (Can view) lets him see the Usage page while IT continues to make the changes.